**Referring to an undefined tool or MCP server in the Claude Messages API**

Position in the conversation decides whether a tool reference is valid in the Claude Messages API. A tool change, or a listing of MCP (Model Context Protocol) tools, can point to a tool or to an MCP server, and that tool or server has to be defined at the position where the reference occurs. If it is not defined there, the request fails with HTTP 400, and the error code is `tool_reference_unresolved`.